The label printer in a bakery's packing room stays silent. The developer described a "print allergen label" operation to the agent, asked for twelve labels, and now sees a session that has stopped making progress.

Nothing is broken. In Claude Managed Agents (beta, header `managed-agents-2026-04-01`), that operation is a custom tool, meaning one that the developer defines and the application executes. Claude never runs it. Each call goes through three steps:

1. Claude emits a structured request for the tool.
2. The bakery's code performs the operation, here sending the job to the printer.
3. The code returns the result to the session.

Custom tool calls are among the tool calls that pause a session. The missing piece is application code that receives each call and answers it, after which Claude uses the result to continue the task.